`client.messages.create` opens every pass of `sampling_loop`, Anthropic's simplified Python SDK agent loop for Claude's computer use toolset (`computer_toolset_20260801`):

```python
response = client.messages.create(
    model=model,
    max_tokens=4096,
    messages=messages,
    tools=TOOLS,
)
messages.append({"role": "assistant", "content": response.content})

tool_results = process_tool_calls(response)
if not tool_results:
    return messages

messages.append({"role": "user", "content": tool_results})
```

The response content joins the history as an `assistant` message. The application's helper `process_tool_calls` runs Claude's requested actions in order and collects their results. An empty collection ends the loop, while a non-empty one goes back in a single `user` message. `TOOLS` declares only the computer use toolset.